The Manatal plugin for Claude covers three kinds of recruiting work. Users can search for candidates and add new ones, they can create jobs and review them, and they can match candidates to roles that are open. According to its Claude marketplace listing, all three are done in plain language.